**Am I right that the Claude Code dev container feature also comes with a VS Code extension, and not only the command-line tool?**

That's right. Besides installing the Claude Code CLI globally, the `claude-code` Dev Container Feature from the anthropics/devcontainer-features repository includes a VS Code customization. Its README has a Customizations heading, and under "VS Code Extensions" it names a single extension identifier, `anthropic.claude-code`. That extension is the only customization the README lists for the feature. The feature itself is added through the `features` block of `devcontainer.json` with the reference `ghcr.io/anthropics/devcontainer-features/claude-code:1`.